**`3d-terrain-design-for-games` is only for exact copies of real locations, correct?**

No, its stated use is wider than that. `3d-terrain-design-for-games` is one of the two components in 3D Terrain Design for Games, a plugin on the Claude marketplace. Its description does cover the case you mention, where someone needs the landscape, terrain or heightmap of a real place for a game. It also applies when the terrain should just look like a real place. Beyond that, the component is meant for questions about sourcing: someone asking where to get such terrain, or asking which website or tool makes it. A game developer who only asks where to find a heightmap of a real mountain falls within its intended use.